**Q: Some machines seem to ignore our Cowork content capture config entirely. Is there a version floor?**

Yes. Each setting that chooses the content in Cowork's OpenTelemetry events needs a minimum Claude Desktop version, and an earlier version ignores that setting:

- The `otlpContentCapture` device key, for a session that runs on the user's computer: 1.15962.0
- The `otlpContentCapture` device key, for a session that runs in the cloud: 1.22209.3
- The organization's **Content capture** checkboxes, for a session that runs on the user's computer: 1.26832.0

Compare the Claude Desktop version on the affected machines with the line for the setting and session type you depend on. Cowork monitoring is available for Team and Enterprise plans.